A finance partner reads "down 12%" in an incident update and replies, "Down from which number?" A second line quotes a count of lost requests with no hint of how busy the service was.

For volume graphs, which plot the one metric an incident moved over time, the claude-tag-oncall plugin for Claude Tag closes both gaps in `references/charts.md`. Every percentage must be attributed to its denominator in the same sentence; the reference phrases the test as "−12% *of what*". Absolute numbers must be quoted with their load context.

The stated reason for the second rule is the daily cycle that most metrics follow. The same absolute delta at midnight and at peak are different claims. An update written to these rules tells the finance partner both the base of the percentage and the load at which the count was taken.